Learning style and outline preferences are two groups in the study profile of the law-student plugin, found in Anthropic's claude-for-legal repository and adjustable with `/law-student:customize`. Learning style covers Socratic vs. summary, how much pushback the student wants, and whether the plugin rewrites their work or only critiques it structurally. Outline preferences covers the outline format (IRAC/CREAC/case-briefing style), the level of rule detail, whether policy discussion is included, and saved outline templates.